A support lead files a ticket with Rafael's team: a Model Context Protocol (MCP) server said its tool list was good for five minutes, yet a tool changed two minutes later. Rafael, who maintains the client, wonders whether the server broke a promise.

It did not. In the MCP specification (version 2026-07-28), `ttlMs` is a freshness hint, not a guarantee. Servers may change the underlying data before the TTL expires. A value such as `ttlMs: 300000` tells the client how long it can reasonably avoid re-fetching, not how long the data will stay unchanged. Rafael's client should therefore not assume a cached list is certainly current. It may re-fetch early when it has reason to believe the data changed, and a `notifications/tools/list_changed` message invalidates a cached `tools/list` result even while its TTL is still running.